**My concern is responsiveness more than billing. Someone steps away from the chat and comes back. Will that next Claude reply be slow with the 1-hour cache?**

In Anthropic's tests on Claude Sonnet 5 and Claude Opus 5, it was not slowed by the break. With the 1-hour prompt cache setting, the turn after a pause kept its warm-cache latency, meaning the response time you get when the prompt prefix is already cached. The observation comes from a 20-issue triage job on the Claude Messages API, where pauses were inserted before turns to compare the 5-minute and 1-hour cache durations. The latency finding was reported for those two models specifically.